Months of tuning went into a museum audio-tour scriptwriter on Claude Opus 5: a chosen effort level, a long system prompt, and several skills. Its developer would like to carry all of it to Claude Fable 5.2 untouched and reuse last quarter's cost forecast.

None of that tuning was measured on the new model, so three checks remain in the migration:

1. Repeat the effort sweep, which means running the team's own evals at different effort levels on `claude-fable-5-2`. The model supports all five levels and defaults to `high`.
2. Re-baseline cost and latency. Claude Fable 5.2 costs $8 USD per million input tokens and $40 USD per million output tokens, where Claude Opus 5 costs $5 USD and $25 USD.
3. Review the system prompt, skills and other instructions, since they were designed for an earlier model.